Two teams share a warehouse inventory bot, and both hit `` `tool_result` blocks must come before other content `` when a long stock count finally reports in. They want one patch that covers both, but their code builds the conversation differently.

With async tools in the Claude Messages API, the stock count arrives as a late result: a `tool_result` block that follows an earlier running result for the same call. The error means that text, an image, or similar content precedes it, and the fix depends on where that content is.

The first team puts a note in the same `user` message as the late result. They move that message's `tool_result` blocks ahead of the note. The second team sends the note as its own `user` message right before the late result. They move the note after the results or drop it.